Daniel is building an overnight workflow in which a script approves requests from Claude Code while he sleeps. Some of those requests are Claude asking the user a question or asking to leave plan mode, and he planned to answer every request with the same bare approval.

The script is a `PermissionRequest` hook, which Claude Code runs when it is about to ask for permission to use a tool. For two tools, `AskUserQuestion` and `ExitPlanMode`, `behavior: "allow"` alone isn't enough: the hook's `decision` object also needs the `updatedInput` field.

Daniel can branch on `tool_name` in the hook's input to catch these two tools. `updatedInput` applies only to `"allow"` and replaces the tool's entire input object, so his value has to include the unchanged fields from `tool_input` next to anything he modifies. The modified input is re-evaluated against deny and ask rules.